During a code review, a senior engineer at an events startup reads the handler that runs when users return from approving Zoom access. It takes whatever authorization code arrives and continues. She wants to know what else the handler should check before trusting the request.

The OAuth 5-Minute Preflight Runbook in the partner-built Zoom plugin for Claude has a guardrail for the `state` parameter, a value that the app generates and then verifies when the callback arrives. Its rules for Zoom user OAuth flows are these:

- Always generate and verify `state`.
- Expire it quickly and consume it once.
- If the callback has a `code` but the state is missing or invalid, reject it and restart auth.

Her review comment asks for all three. A callback that carries a `code` alone is not accepted, and the user is sent through authorization again.